**Placing an organization's mod before or after user-installed mods**

An organization's Claude Code mod normally handles an event ahead of the mods a user installs. To have it run after them instead, the organization lists it in the `appendPlugins` setting; those mods come third, followed only by Claude Code's other built-in mods. At the front of the chain stands the built-in guard `sec-default@builtin`, when it loads. Next come mods named in the `prependPlugins` setting, then the organization's remaining mods that `appendPlugins` doesn't list. User-installed mods form the second group, after all of these.